Luis runs operations for a catering company and has been putting off an inventory tracker. Whenever he starts with AI, he has no target in mind and chases a finished tool until he gives up.

The 4D Framework exercise in Claude Academy's AI Fluency for Builders course offers a tighter routine. Luis picks one real task that is waiting for him, taken from his builder brief, the document learners create in an earlier lesson. Before opening AI, he writes down two things. The first is which competencies apply among Delegation, Description, Discernment, and Diligence, and most real tasks involve more than one. The second is what "good enough" looks like for this output.

He then takes one round with AI on the tracker. The aim is a useful starting point, not a finished product.